`sessions_with_file_edits_count`, part of `cowork_metrics` in the List User Activity response (`GET /v1/organizations/analytics/users`), counts distinct Cowork sessions containing at least one successful file-edit tool call. In date-range mode, meaning a request over a span starting at `starting_date` instead of one `date`, it is approximate, with typical error under 2%. It is null while the file-edit metrics are not enabled for the organization, and also on aggregated rows where a distinct count cannot be computed. This Claude API endpoint needs a Claude Enterprise plan and a `read:analytics` key.